**Q: One of our downtime records ends before it starts. I assume Claude for Manufacturing throws the whole stoppage out of the report?**

Only its minutes are excluded. The data-consolidate skill in Claude for Manufacturing flags a `downtime_events` row with `end_before_start` when `ended_at` is earlier than `started_at`. The stated duration is not trusted, so the row's minutes are held out of every minutes total and out of the minutes ranking. The stoppage still counts as an event, and the exclusion is stated with the row.

A related flag, `duration_mismatch`, fires when the stated duration differs from end minus start by more than a minute. Both figures are shown, and the minutes are held out in the same way until the plant says which figure is right.